**What does `thread_fingerprint_mismatch` mean? I only tweaked one setting on a later turn.**

That tweak is the likely cause. With Message Threads (beta header `message-threads-2026-08-12`), the Claude Messages API stores your conversation server-side and expects certain request fields, called fixed fields, to stay the same throughout the thread. A request that departs from them gets a 400 with `error_code` `thread_fingerprint_mismatch`.

You have two ways out. Put the fixed fields back as they were and resend, or, if you really want the change, start a new thread with `"thread": {"type": "create"}`. The top-level `cache_control` is one fixed field. On the Claude API, adding or dropping server-side `fallbacks` partway through a thread also triggers this error, although its value may change.